How much JSON does it take to remove a single ability? Chidi, who maintains the software for a city bike-rental scheme, expected a long block when he decided that his repair-log assistant shouldn't search the web.

In Claude Managed Agents (beta, `managed-agents-2026-04-01`), two fields do it. The built-in toolset is the `agent_toolset_20260401` entry in the agent's `tools`, and its `configs` array holds per-tool settings. An object there needs `name`, which identifies the tool, and `"enabled": false`, which turns that tool off:

```json
{ "name": "web_search", "enabled": false }
```

Each such object covers one tool. Since summarizing repair logs doesn't need the web at all, Chidi adds a second object for `web_fetch`:

```json
"configs": [
  { "name": "web_search", "enabled": false },
  { "name": "web_fetch", "enabled": false }
]
```

The array goes inside the toolset entry in the raw HTTP body that he sends to `POST https://api.anthropic.com/v1/agents`.